User-facing progress updates are listed as a model-specific prompting difference in five Anthropic guides: those for Claude Fable 5.2 (also Claude Mythos 5.2), Claude Fable 5.1 (also Claude Mythos 5.1), Claude Sonnet 5.5, Claude Opus 5.5 and Claude Opus 5. Three other guides list related topics under different wording. Claude Opus 5.6 has "progress updates," Claude Sonnet 5.6 has "progress updates and reports," and Claude Fable 5 (also Claude Mythos 5) has "long-run progress claims."